**Q: How do I kill a tunnel token for a Claude Platform MCP tunnel for good? And must I click through a UI, or can a script handle it?**

Archive the tunnel. For MCP tunnels on Claude Platform, which are in research preview, archiving has two effects: the tunnel token becomes invalid, and the domain is detached from the tunnel.

You have two routes. In the Claude Console, open the **MCP tunnels** list and archive the tunnel from there. Archiving is also available over the API, which suits a script.

Archiving appears in both the response to a suspected breach and the routine teardown of a tunnel, and in each case it comes after you have stopped the tunnel stack.